Before C# code can print a page number or character range from a Claude API citation, it has to unwrap the entry to a specific type. Handling several kinds in one place suits a `switch (citation.Value)` with cases such as `CitationCharLocation c` and `CitationPageLocation p`. Checking for one kind suits a `TryPickCitation...` method. Both approaches work on the same SDK type, the union named `TextCitation`.

```csharp
if (citation.TryPickCitationCharLocation(out var c))
{
    Console.WriteLine($"{c.CitedText} (chars {c.StartCharIndex}-{c.EndCharIndex})");
}
```